Side-by-side comparison is a cheap quality check for a latency change in a Claude API project that has no eval. It places the outputs of the old setup next to those of the new setup on a sample of real inputs. `/claude-api latency-optimize` uses it in unattended runs that have a budget but no eval, and suggests it to users who cannot build an eval right away. Results checked this way are still labeled "quality not checked".